A family physician leaving a hospital system to open her own direct primary care clinic wants one system for patient charts and billing, built for primary care. Elation Health fits that description. It is a clinical electronic health record (EHR) and billing platform for primary care. Anthropic's customer story about the company puts its reach at more than 46,000 clinical users caring for 24 million patients across 50 states. Elation delivers AI-native solutions for three kinds of organization: independent practices, direct primary care and concierge clinics, and primary-care-led enterprises. Her new clinic falls in the second group. One of Elation's AI features is Clinical Insights, which summarizes a patient's chart inside the EHR and is powered exclusively by Claude Haiku 4.5.